# Code review: moving a vault update to Claude Platform on AWS

**Context.** The script edits a vault, the Managed Agents beta object (`BetaManagedAgentsVault`) that keeps credentials for agents to use during sessions. It was written for the Claude API and is being ported to Claude Platform on AWS.

**Submitted code**

```bash
curl https://aws-external-anthropic.$AWS_REGION.api.aws/v1/vaults/$VAULT_ID \
    -H 'Content-Type: application/json' \
    -H "Authorization: Bearer $ANTHROPIC_API_KEY" \
    -d '{"display_name": "Example vault"}'
```

**Comment 1: the URL is right.** The regional host followed by `/v1/vaults/$VAULT_ID` is the AWS address for this call.

**Comment 2: the authentication was not ported.** The bearer API key belongs to the `api.anthropic.com` form of the request. Anthropic's AWS example signs with `--aws-sigv4` and `--user`, and passes the session token in `x-amz-security-token`.

**Comment 3: the Anthropic headers were dropped.** Update a Vault accepts three optional headers: `anthropic-version` (a string), `anthropic-beta` (an array of beta names) and `anthropic-workspace-id` (a string). The AWS example sends all three. The version `2026-10-21` and the beta name `managed-agents-2026-04-01` appear together in the example requests for every platform, so please match them.

**Revised code**

```bash
curl https://aws-external-anthropic.$AWS_REGION.api.aws/v1/vaults/$VAULT_ID \
    -H 'Content-Type: application/json' \
    -H 'anthropic-version: 2026-10-21' \
    -H 'anthropic-beta: managed-agents-2026-04-01' \
    --aws-sigv4 "aws:amz:$AWS_REGION:aws-external-anthropic" \
    --user "$AWS_ACCESS_KEY_ID:$AWS_SECRET_ACCESS_KEY" \
    -H "x-amz-security-token: $AWS_SESSION_TOKEN" \
    -H "anthropic-workspace-id: $ANTHROPIC_AWS_WORKSPACE_ID" \
    -d '{"display_name": "Example vault"}'
```

`AWS_REGION` is used twice, once in the hostname and once in the signing string.